At a design studio in Osaka, an illustrator wants Claude's menus in Japanese but hesitates to change anything in the middle of a workday. She assumes there is some extra apply step that she might get wrong. In the Claude web and desktop apps, the interface updates automatically once a new language is chosen. She clicks her profile icon in the lower left corner, opens the "Language" section, and selects Japanese, and the interface changes over on its own. If she later prefers English again, picking English in the same "Language" section updates the interface automatically in the same way.